`customize` is the skill in the Regulatory Legal plugin for Claude that offers guided customization of a user's regulatory practice profile. It lets the user change one thing without re-running the whole cold-start interview, the setup step that builds the watchlist, indexes policies and learns the materiality threshold. Settings it can adjust include the watched regulators, the policy library index and the materiality threshold.